Three small gaps, each with a different cause and each too minor for the eval to register by itself, pose a problem for a developer hill-climbing a Claude-powered app. Ordinary rounds test one hypothesis apiece and do not combine fixes that have nothing to do with one another. There is exactly one exception, meant for gaps that cannot be measured individually: their fixes are combined in a round called a breadth pass.